Changing the system prompt or tools that future Claude Managed Agents sessions rely on does not call for a replacement object. The configuration is persisted and versioned, so the developer updates the existing resource in place and keeps referring to it by ID. That resource is the agent. It has to exist before any session can start, because a session identifies it by ID. A session can override `model`, `system` or `tools` for itself only, but it still references an agent created beforehand.